**Our Claude Managed Agents environment is going to be `self_hosted`. I took that to be the network setting too. Is there another knob?**

There is. In the Managed Agents beta, hosting and network access are separate settings in the environment's `config`. The outer `config.type` says whether the environment is `cloud` or `self_hosted`. Network access sits one level down in `config.networking`, a union type whose own `type` is `unrestricted` or `limited`. This create body picks a cloud environment with limited networking:

```json
{
  "name": "build-env",
  "config": {
    "type": "cloud",
    "networking": { "type": "limited" }
  }
}
```

Since `networking` is a union, look at your SDK's types for the exact shape of each variant.